**Should a pre-resized image be a multiple of 28 pixels?**

An image resized in your own code for the Claude API often has sides that are not multiples of 28, such as 924×1307. Send it exactly as it is, with nothing added. Claude fills out the bottom and right edges itself (to 924×1316 in this case), and the origin of the returned coordinates stays where it was. That server-side step is called padding, and it is Claude's job.